Each entry in `usage.iterations` carries its own `model`, `input_tokens`, `output_tokens`, `cache_read_input_tokens` and `cache_creation_input_tokens`. When a fallback model answers under server-side fallback, the Claude API beta that retries refusals on another model, the order is one `message` entry per declining model, then `fallback_message`. An attempt that runs server tools has more than one entry. In this example, top-level usage equals the fallback attempt's counts:

```json
"usage": {
  "input_tokens": 412,
  "output_tokens": 264,
  "iterations": [
    { "type": "message", "model": "claude-fable-5", "input_tokens": 535, "output_tokens": 0, "cache_read_input_tokens": 0, "cache_creation_input_tokens": 0 },
    { "type": "fallback_message", "model": "claude-opus-4-8", "input_tokens": 412, "output_tokens": 264, "cache_read_input_tokens": 0, "cache_creation_input_tokens": 0 }
  ]
}
```